# Questions and answers on List Academy Enrollments (Claude API, beta)

**Which request shows an organization's Claude Academy enrollments?**
The List Academy Enrollments endpoint does. It belongs to the Claude API's beta organization endpoints, its method is GET, and its path is `/v1/organizations/academy/enrollments`.

**Whose enrollments are listed?**
The list covers the Academy Enrollments of the organization's members.

**What does a single enrollment cover?**
Each one concerns a single member and a single Claude Academy course, and it shows that member's progress in that course. The object that represents it is `BetaAcademyEnrollment`, described as "One member's record in one Claude Academy course."

**Can one enrollment describe a member's work in two courses?**
It cannot, because an enrollment is scoped to one course. If a member has a record in each of two Claude Academy courses, those are two separate `BetaAcademyEnrollment` records. Likewise, two members with records in the same course have a record each.

**How many kinds of actor does the API define for enrollments?**
It defines one. The type `BetaAcademyEnrollmentActor` has a single variant, meaning a single concrete form that its values take. That variant is `BetaAcademyEnrollmentUserActor`, and no alternative is listed beside it.

**How can the similar names be kept apart?**
`BetaAcademyEnrollment` is the member-and-course record. `BetaAcademyEnrollmentActor` is the actor type, and `BetaAcademyEnrollmentUserActor` is the only variant of that type. List Academy Enrollments is the name of the beta endpoint, called as `GET /v1/organizations/academy/enrollments`.